**Starting from an empty directory: how do I make the certificate authority for a hand-installed MCP tunnel?**

For the manual Docker Compose install of MCP tunnels on Claude Platform (research preview), create the folders, then a self-signed RSA 2048 CA valid for 3650 days. You need `openssl` 1.1.1 or later.

```bash
mkdir -p mcp-tunnel/{data,config}
cd mcp-tunnel

openssl req -x509 -newkey rsa:2048 -nodes \
  -keyout data/ca.key -out data/ca.crt \
  -days 3650 -subj "/CN=mcp-tunnel-ca" \
  -addext "basicConstraints=critical,CA:TRUE" \
  -addext "keyUsage=critical,keyCertSign,cRLSign" \
  -addext "subjectKeyIdentifier=hash"
```

You get `data/ca.key` and `data/ca.crt`. The three extensions are set explicitly with `-addext` so the CA meets the tunnel's certificate requirements no matter what your distro's `openssl.cnf` does by default.